**Pull request feedback: first inventory agent on Claude Managed Agents**

The pull request description reads as follows:

> Adds an agent and opens a stream. Uses the built-in toolset plus a custom `adjust_stock` tool that returns whatever our warehouse service sends. One permission policy, `auto`, for everything, since custom tools have no policies anyway.

**Comment 1: two steps are missing.** The minimal end-to-end path in Claude Managed Agents is agent -> environment -> session -> stream. The description jumps from the first step to the last, so please show where the environment and the session are created. Vaults are the fourth building block next to agents, sessions and environments, so say whether this change needs one. As this is our first run, confirm that the onboarding prerequisites and the account and region requirements are met.

**Comment 2: the mix of tools is fine, but the result handling is not.** The platform offers a built-in toolset and accepts custom tool definitions, so `adjust_stock` fits as a custom tool. Tool results have a defined wire format, however, and the warehouse response has to be returned in that format.

**Comment 3: the claim about policies is wrong.** Permission policies do cover custom tools. Three types exist, `always_allow`, `always_ask` and `auto`, and they can be configured per tool. A tool that changes stock levels deserves its own decision, and `always_ask` is worth considering for it.

**Comment 4: handle `auto` fully wherever it stays.** That policy has three possible outcomes, and the client should account for each. Please log the related event fields, `evaluated_permission` and `evaluation`, so reviewers can inspect them during testing.